**Q: I'm new to the Common Room plugin's manager reports. What's the difference between a contact being "researched" and a record being "actioned"?**

These are two separate metrics in the manager-report skill of the partner-built Common Room plugin (in the anthropics/knowledge-work-plugins repository). `contactsResearched` counts contacts a sales rep viewed, opened the profile of, copied the email or phone number of, or emailed. `recordsActioned` counts records the rep messaged, sent somewhere, changed the segment status on, or completed a task for. Both metrics accept the same groupings in `commonroom_query_analytics`, the tool that totals results on the server: `rep`, `team`, `segment`, or a pair of these.